Planning and bulk token generation can be assigned to different models within a single Claude API request. In this arrangement a faster, lower-cost model writes most of the output and turns to a more intelligent model for planning. The model that does most of the generating is called the executor, and the one consulted for plans is called the advisor. This split of duties is how the advisor tool, a beta server-side tool, operates.